Three names cover cache diagnostics for a C# developer calling the Claude API. Two of them are types, `ContentBlockParam` and `CacheControlEphemeral`. The third is a setting that takes the ID of a previous message. All of this lives on the non-beta side of the Anthropic C# SDK, so requests go out through `client.Messages.*` rather than `client.Beta.Messages.*`. The setting is written as `Diagnostics = new() { PreviousMessageID = ... }`.